`/claude-api cost-optimize` is the claude-api skill command for reducing what a Claude app spends while its quality holds. It connects to `/claude-api build-eval`, the workflow that creates an eval and a baseline score. When cutting spend was the reason for building the eval, the handover points the user to `/claude-api cost-optimize` as the follow-on. If cost-optimize itself sent the user to build the eval, the work returns to it after the commit decision.